**Cheaper ways to make a part stay internal in claude-for-manufacturing**

A cheaper way to make a part is an idea for the estimator under the claude-for-manufacturing geometry estimate contract, and customers neither see it on their quote nor receive it as an offer. Sending a design change back to a customer would be a separate workflow, gated separately, which has not been built. An estimate may still note such ideas for use inside the plant, giving each an `idea`, a `why` and a `what_it_would_change`, in the optional list `cost_down_proposals`.